**Quick check: does `enroll_end_user` in Claude API user profiles mean the profile's end-user signs up for a program?**

Yes. In the Claude API's beta user profiles, `enroll_end_user` is the value of the `type` field on the `BetaUserProfileEnrollEndUserAction` object:

```
type: "enroll_end_user"
```

This action means that the end-user whom the user profile represents enrolls in a program. The object is the variant listed for `BetaUserProfileAction`, the type that names what the person opening an action URL does, where an action URL is a link to the Verification Portal. Because `BetaUserProfileAction` is discriminated by `type`, the value `"enroll_end_user"` is what marks an action as this enrollment.